**Briefing: What Two Customers Said About Anthropic's API Web Search**

Anthropic's May 7, 2025 announcement of web search on the Anthropic API featured two customers. The tool launched for Claude 3.7 Sonnet, the upgraded Claude 3.5 Sonnet, and Claude 3.5 Haiku. The assessments below are the customers' own.

**Quora.** Anthropic said Quora was bringing web search to its AI platform, Poe. Spencer Chan, Head of Poe Product at Quora, focused on cost and speed: "Anthropic's web search tool is a welcome addition to the Poe platform. It is cost effective and delivers search results with impressive speed, which will benefit people who need access to real-time information while using Claude models on Poe."

**Adaptive.** Adaptive (Adaptive.ai) is an AI tool for consumers to create end-to-end apps. Co-founder Dennis Xu spoke about thoroughness and research: "Anthropic’s web search delivers consistently thorough results that have outperformed other tools we’ve tested. The depth and accuracy of Claude’s responses and its ability to function as a research agent will make a significant difference in how effectively we enable our customers to build web-enabled products."

**Anthropic's description of the research behavior.** Anthropic said that Claude can operate agentically with the web search tool. It can conduct multiple progressive searches, letting the results of earlier ones shape subsequent queries, in order to do light research and generate a more comprehensive answer. Query refinement may also happen behind the scenes. Developers control the multiple-search behavior by adjusting a parameter named `max_uses`.